An operations director has let two outside tools, a recruiting assistant and a data-cleaning app, charge their Claude API usage to her company's Anthropic account. She wants a separate monthly cap on each and a way out if one costs too much.

Linked billing, the beta feature that bills a product's usage to the customer's Claude Platform organization, offers both. Customers can set a monthly spend limit for each product, so the recruiting assistant and the data-cleaning app can have different limits. Customers can also unlink at any time.

Two details affect how she reads the numbers. The limit isn't exact, so she shouldn't treat it as a precise cutoff. Anthropic also uses list prices to measure progress toward a limit, so each product's progress toward its cap is counted at list prices.